# Briefing: Data and Argument in Grades 6–8 Science

**Subject.** The grades 6–8 structure in the science reference of the `k12-lesson-plan-creation` skill, from Anthropic's k12-teacher-skills repository. The band is characterized as integrated, quantitative and built on formal argumentation.

**Sequence.** A lesson opens with a Launch Phenomenon (5–10 min), moves to the Investigation (20–25 min) and then holds an Argumentation Discussion (15 min). It continues with a Claim-Evidence-Reasoning Explanation (10 min) and Model Revision (5–10 min), and it closes with a Formative Check (5 min).

**Working with data.** The Investigation is a quantitative investigation or data analysis in which the SEP (science and engineering practice) is assigned explicitly. Graphs, rates, proportions and computational models are used as appropriate, and students are expected to analyze, interpret and make sense of data, not merely record it. The plan lists three or more look-fors, giving specific behaviors and teacher moves for the SEP in use and for the foregrounded crosscutting concept (CCC).

**Arguing from data.** Students defend claims with specific data points rather than patterns alone. The teacher steers explicitly toward the CCC with a prompt such as "What does your data tell us about [energy and matter / systems / cause and effect]?" Prior knowledge does not qualify as evidence, which must come from the investigation: "I already knew that" is not scientific evidence. For teachers confirmed to use the OpenSciEd curriculum, the discussion includes updating the class consensus model or tracking board.

**Fixed requirement.** Quantitative reasoning is not optional. Where the data is quantitative, students must put numbers, not just qualitative descriptions, in their claims and Claim-Evidence-Reasoning responses.